The cold-start-interview skill of the commercial-legal plugin (anthropics/claude-for-legal) requires a review step before the practice profile, the team's configuration file, is written. Claude is to list any questions that were skipped or answered with placeholders, especially the playbook positions, the "one thing" (the team's deal-breaker) and the seed agreements. It then asks whether the user wants to fill them now or leave them as placeholders, and waits. The skill forbids a profile with silent gaps: each placeholder should be the user's deliberate choice to skip.